# Questions and answers for readers of a reg-gap-analysis report

The reg-gap-analysis skill, in the AI Governance plugin of Anthropic's claude-for-legal repository, instructs Claude to compare an AI regulation with company practice and write a remediation plan.

**How is the plan organized?**
A role-dependent work-product header comes first, then the effective date, the enforcement start if it differs, and the company's standing as Builder, Deployer or Both. Four sections follow. Must-do before enforcement and Should-do are tables of gap, fix, owner, due date and status; Already compliant and Accepted gaps complete the set.

**Why list gaps nobody will fix?**
Documenting accepted risk is, in the skill's view, better governance than leaving it silently unaddressed, so each accepted gap shows its rationale and who accepted it. Already compliant gathers the requirements with a gap of None, as context for the legal or executive summary.

**Can Claude fill a hole in the research on its own?**
It is told not to. When the configured legal research tool yields few or no results, Claude reports them, stops, and offers to broaden the query, switch tools, search the web under the tag `[web search — verify]`, or flag the matter as unverified. A lawyer chooses whether lower-confidence sources are acceptable.

**What do the bracketed labels show?**
They record origin and are never stripped or collapsed. Retrieved citations read `[Westlaw]`, `[EUR-Lex]`, `[regulator site]` or the MCP tool name, and the user's own read `[user provided]`.

**Why does a date say "effective date: confirm with counsel"?**
The Role under `## Who's using this` in the plugin's CLAUDE.md is Non-lawyer, and the date is uncertain. Such items collect in a final section, "Things I'm not certain about — ask your attorney to confirm before relying on this:", stating what was said, what is uncertain and why it matters to the gap. Lawyers keep inline `[verify]` tags.